**Three ways to extend Claude in the Claude Code VS Code extension**

The Claude Code VS Code extension adds a chat panel where you talk with Claude, and the prompt box at the bottom of that panel is where you write prompts and run commands. From the prompt box you can extend what Claude works with in three directions. Model Context Protocol (MCP) servers connect Claude to other services. Plugins add features. A connection to Chrome lets Claude use your browser.

An MCP server gives Claude access to external tools, databases, and APIs. Typing `/mcp` in the prompt box opens a dialog where you add a server, either as a local command with the stdio transport or as a URL with the HTTP transport.

A plugin adds skills, hooks, and MCP servers to Claude Code. MCP servers therefore appear in two places in this picture: you can add one yourself through the `/mcp` dialog, and they are also among the things that plugins add. The entry point for plugins is `/plugins`, which opens the plugins dialog when you type it in the prompt box.

Browser access works through a mention at the start of a prompt. When you want Claude to test a web app or read console logs, type `@browser` and then the task in the prompt box. Claude in Chrome has prerequisites, and you should check them before giving Claude a browser task.